**Unreadable thinking blocks in the Claude API**

Thinking blocks that a model can't read are dropped by the Claude API silently: the request raises no error, and the dropped blocks aren't billed. This matters after a refusal, since none of the permitted fallback models can read the thinking produced by the model that declined. If Claude Opus 5 declines and `claude-opus-4-8` takes over, the answer is written without Claude Opus 5's reasoning.